**Resolution order for Claude Code plugin components**

Resolution order is the sequence Claude Code follows when it loads a plugin's components. Standard locations are scanned first: `./commands/`, `./agents/`, `./skills/`, `./hooks/hooks.json` and `./.mcp.json`. After those come the custom paths specified in the `plugin.json` manifest, namely the paths from the `commands` and `agents` fields and the files from the `hooks` and `mcpServers` fields.